# Troubleshooting: a slow, expensive turn in Claude Code that you didn't ask for

**Symptom:** One turn in Claude Code is slower and costlier than its neighbors, as if the prompt cache (the API's store of already processed request content) had been missed, yet you never ran `/model` or `/fast`.

**Did you toggle plan mode while using `opusplan`?** That setting can switch between Opus and Sonnet when plan mode is toggled. A model change starts a fresh cache on the next request.

**Was a request flagged?** Automatic model fallback moves the session to a fallback model after a flagged request, and that model also begins with a fresh cache.

**Did a skill or command run?** When its `model` value applies and differs from the session's current model, that turn is a model switch, and the entire conversation history is read with no cache hits. The session model comes back on your next prompt. If the skill or command uses `context: fork`, the value goes to a subagent with its own cache instead.

**Did you hit a rate limit in fast mode?** Fast mode and standard speed keep separate caches. Claude Code's own fallback to standard speed after a rate limit counts as a toggle, and so does its later return to fast mode. Each such toggle reads uncached whatever the destination speed doesn't have cached.

**Did a remote MCP server lose its connection?** This check applies to sessions without tool search, where MCP tool definitions load upfront. An automatic reconnect normally keeps the cache and leaves the server's definitions unchanged. The exception is a request sent during the reconnect, which can add the `WaitForMcpServers` tool if the conversation hasn't listed it yet. That addition invalidates the cache once, and the tool remains listed for the rest of the conversation.